Unread customer mail gets prioritized, with replies drafted, by `inbox-sweep`. Finding a slot, drafting the invite, booking it and recording it in the CRM is the job of `schedule-meeting`. For attaching a call, meeting or email to the correct account, opportunity and contact, there is `log-activity`. Calls processed, CRM current, commitments captured and tomorrow's top three come from `end-of-day`, and the week's closed, moved and slipped deals plus Monday's agenda come from `weekly-wrap`. Anthropic's Sales plugin lists these five under "Your day".